`memory_store_id=` is the keyword that names the store in Python SDK calls aimed at one object in a Claude Managed Agents memory store (public beta). `memory_versions.retrieve` and `memory_versions.redact` take the ID of a version (an immutable snapshot) first, and `memories.delete` takes the memory ID first. `memory_versions.list` differs: its first positional argument is the store ID.

```python
client.beta.memory_stores.memory_versions.list(store.id, memory_id=mem.id)
client.beta.memory_stores.memory_versions.retrieve(version_id, memory_store_id=store.id)
client.beta.memory_stores.memory_versions.redact(version_id, memory_store_id=store.id)
client.beta.memory_stores.memories.delete(mem.id, memory_store_id=store.id)
```